**Code and agents in fund finance: who does what**

In several back-office use cases in Anthropic's guide "The AI investment firm", code handles the reconciling and recomputing, while agents or Claude explain results, assemble material and write drafts. The table compares four tasks.

| Task | What code does | What agents or Claude do |
|---|---|---|
| Checking the administrator's net asset value (NAV) | Reconciles positions, prices, accruals, and fees against the administrator's NAV | Agents propose a root cause for each break, meaning each item that fails to reconcile |
| Recalculating fees, carry, and waterfalls | Recomputes management and incentive fees and carry from the fund documents, investor by investor | Claude explains any differences from the administrator's figures |
| Supporting the valuation of private holdings | No role described | Agents assemble the valuation support pack, with comparables and a memo |
| Supporting regulatory filings | No role described | Agents assemble the data and draft a comparison with the prior filing |

The fee recalculation carries a condition. The terms of side letters and of the limited partnership agreement (LPA) need to be in a structured table for the code to work from.

The last two rows each have a named recipient. The valuation support pack is assembled for the valuation committee, and the filing data and comparison are prepared for the filing's preparer. As examples of filings, the guide lists Form PF and Form ADV in the US, and Annex IV reports under the AIFMD in the UK and EU.